The editor of a theatre-programme app has a "Keep writing" button under Claude's long drafts. Right now it is always lit, and sometimes pressing it leads nowhere. The developer wants it enabled only when the draft can really be picked up again.

Resumable Messages, a beta feature (header `resumption-2026-10-08`), reports this in `stop_details.resumption`. When that object is `{"type": "available", "token": "..."}`, the turn can resume. Two other types exist today: `unavailable`, and `available_on_other_model`, which appears at a refusal. More types can be added, so the button's logic should test for `available` and not try to list everything else. In Python, on the parsed JSON:

```python
resumption = response["stop_details"].get("resumption") or {}
show_keep_writing = resumption.get("type") == "available"
```

With this test, a type the app has never seen leaves the button dimmed.